Noah, a startup engineer, cannot decide whether to patch a notification feature in quickly or restructure the module properly. He would like to see real alternatives. Phase 4, Architecture Design, of the `/feature-dev` command in the Feature Development Plugin (anthropics/claude-plugins-official) has the goal of designing multiple implementation approaches with different trade-offs.

The command tells Claude to launch 2-3 code-architect agents in parallel, each with a different focus. The minimal changes focus looks for the smallest change and maximum reuse. The clean architecture focus aims at maintainability and elegant abstractions. The pragmatic balance focus combines speed and quality. Noah's quick patch corresponds to the first focus, his restructuring to the second, and the third sits between them.